Marcus is designing a database table that mirrors which connectors his university's staff are stopped from requesting in Claude Enterprise. He added a `block_id` column and cannot find any value to fill it with.

There is no such value. A Connector Request Block, the Claude Connectors API object that stops members from asking for one directory connector, has no ID of its own. It is addressed by `directory_connector.id`, the ID of the blocked connector's listing in the connector directory, prefixed `mcpd_`. Marcus can store that ID in place of `block_id` and use it in the path of `GET /v1/organizations/connector_request_blocks/{directory_connector_id}`, sent with `anthropic-beta: ce-connectors-2026-09-16`.

The Connectors API is in beta and limited to Claude Enterprise organizations. It is unavailable to Claude Platform (Claude Console) organizations and to organizations with HIPAA readiness enabled.